A fourth-grade teacher worries that once she sorts children into groups on Monday, they stay stuck there all week no matter what they show her. Two required elements in the science reference of Anthropic's `k12-lesson-differentiation` skill address this.

The formative check is a concrete mid-lesson or end-of-lesson prompt, either an exit ticket or a check of the CER, the explanation students write. "Circulate and observe" does not qualify. The check appears inline in the phase where it occurs.

Flexible-grouping language ties tier assignments (below, at or above) to the evidence from this particular lesson, and keeps them revisable during the lesson based on the formative check. It appears as a compact callout box in the lesson header. If a child in her Below group shows more on the check than expected, the plan allows her to move that child during the lesson.